`JoinParam4WithoutLogin` holds the join details in the Zoom plugin's video bot example for the Windows Meeting SDK. The bot sets `userType` to `SDK_UT_WITHOUT_LOGIN`, reaches the structure through `joinParam.param.withoutloginuserJoin`, and fills in `meetingNumber`, `psw` and `userName`. It sets `isVideoOff = false`, since video has to be on for the virtual camera, and `isAudioOff = true`.

```cpp
JoinParam joinParam;
joinParam.userType = SDK_UT_WITHOUT_LOGIN;

JoinParam4WithoutLogin& params = joinParam.param.withoutloginuserJoin;
params.meetingNumber = 1234567890;
params.psw = L"password";
params.userName = L"Video Bot";
params.isVideoOff = false;  // Video ON to use virtual camera
params.isAudioOff = true;
```